While debugging, a site reliability engineer named Farah wants to catch a whole family of Claude Code events without registering each by name. She tries the broadest pattern she can think of and notices that no telemetry events arrive.

In a Claude Code mod, the event name passed to `on` may be a wildcard:

```javascript
on('classic.*', hook)
on('*', hook)
```

Here `hook` is her handler function. The name `'classic.*'` matches every settings hook event. The name `'*'` is wider and matches most events, with an exception that explains Farah's gap: telemetry events fall outside it. To receive one of those, she registers it under its own name and passes the filter `{ to: 'collector' }` as the second argument to `on`, the position that Claude Code calls the matcher.